Consider an assistant built on Claude Opus 5.5 that reuses a long cached prompt in fast mode, gets rate limited, and resends the turn at standard speed. That resent turn misses the prompt cache even though its text is unchanged. Speed is the cause: on Claude Platform, a request made with `speed: "fast"` and a request at standard speed do not share cached prefixes, so falling back from fast mode means a prompt cache miss.